**Listing a workflow you taught Claude**

A developer who has written workflow guidance for Claude as a skill, and wants people to find it in the Claude directory, can't submit the skill by itself. Skills get into the directory inside a larger package, which may also carry an MCP connector, commands, agents, or UI. That package is the Claude plugin, and it is the route by which skills reach the directory.